Returning from two weeks off, an office manager named Hal can't remember which documents he was last working on, where the vendor contract is, or which coworkers he gave it to. Clicking through folders is taking his whole morning.

Claude can answer these questions through the Google Drive connector. With the connector turned on in a conversation, Claude can search his Drive, list his recent files, check a file's details and who it's shared with, and read a file's content. Hal can ask Claude to list his recent files, then to find the vendor contract, report who it's shared with, and summarize the renewal terms.

One caution applies when Claude reads. For a very large file of any type, the content that Claude receives can be incomplete, so a summary of a huge document may not reflect all of it.